**Recording a platform's own decision about a customer account**

When a platform restricts an end customer's account and may later restore it, the customer's user profile in the Claude API can state this as `suspended`. An account that the platform has barred is `blocked`, and the third value is `active`. None of these values moves the statuses that Anthropic reports for the profile: a profile's status in a program, for example, is decided by Anthropic and is unaffected. The type that holds this platform-stated decision, and only that decision, is `UserProfileExternalUserAccountStatus`.

```
"active" or "suspended" or "blocked"
```